Some jobs call for one very long reply from Claude: drafting something the length of a book, scaffolding a large body of code, extracting data exhaustively, writing technical documentation, or working through a long chain of reasoning. For these long single-turn responses, the fitting tool on Claude Platform is extended output in the Message Batches API, a beta feature requested through the header `output-300k-2026-03-24` on a supported model.